A trade journalist drafting a piece on construction safety wants figures that explain why collecting more video has not solved the problem on its own. Anthropic's case study of Presien, a company that detects hazards with computer vision on heavy machinery, offers two. It states that construction and mining sites generate massive amounts of data, but less than 5% of it is ever acted on. It also cites a U.S. Bureau of Labor Statistics estimate that every 104 minutes a worker dies from a preventable injury in the U.S. Operators generate enormous volumes of video and sensor data for incident prevention and site management, and the case study sums up the challenge as "a flood of data with no way to reason over it."